After moving to two servers, a grant-writing assistant finds that some nonprofits finish the Claude approval page but never get linked. The server handling the callback lacks values that the other server kept in memory.

The code exchange in Claude Platform OAuth (beta) needs two values from the original authorization request: the same `redirect_uri`, and the PKCE `code_verifier`, the secret from which the `code_challenge` was computed. Both belong in shared storage. The app sends a `POST` to `https://auth.claude.com/v1/oauth/token`:

```json
{
  "grant_type": "authorization_code",
  "code": "<code from the callback>",
  "redirect_uri": "https://grants.example.com/callback",
  "code_verifier": "<PKCE code verifier>",
  "client_id": "<client ID>",
  "client_assertion_type": "urn:ietf:params:oauth:client-assertion-type:jwt-bearer",
  "client_assertion": "<JWT from your identity provider>"
}
```

The last three fields authenticate the app. A code that doesn't match the `redirect_uri` or `code_verifier` returns `invalid_grant`, and the mismatch uses up the code.